**Token measurement, cached tool definitions and programmatic tool calling**

Measuring input tokens, caching tool definitions and programmatic tool calling are the three ways to spend less on an agent that uses tools with Anthropic's Messages API. The measurement covers the input tokens in each request, meaning the tokens that the agent sends to Claude. The caching applies to the tool definitions, which describe the agent's tools to Claude. Programmatic tool calling is the third measure. Each of them targets cost, as distinct from tool call correctness or waiting time.